# How to title and tag past sessions with the TypeScript Agent SDK

An application built on the TypeScript Agent SDK (`@anthropic-ai/claude-agent-sdk`) can label its past sessions so that they are easier to recognize later. Two functions do this. Each one identifies the session by its UUID and returns `Promise<void>`.

**1. Get the session's UUID.** `listSessions()` returns past sessions newest first, each with a `sessionId`.

**2. Set a title.** Call `renameSession(sessionId, title, options?)`. The function renames the session by appending a custom-title entry. The `title` has to contain something once whitespace is trimmed, so a string of spaces doesn't qualify.

**3. Set a tag.** Call `tagSession(sessionId, tag, options?)` with a string.

**4. Remove the tag when it no longer applies.** Call `tagSession()` again with `null` as the `tag` argument.

```typescript
import { listSessions, renameSession, tagSession } from "@anthropic-ai/claude-agent-sdk";

const dir = "/path/to/project";
const [latest] = await listSessions({ dir, limit: 1 });

if (latest) {
  await renameSession(latest.sessionId, "Checkout refactor", { dir });
  await tagSession(latest.sessionId, "in-review", { dir });

  // Later, once the review is finished:
  await tagSession(latest.sessionId, null, { dir });
}
```

You can run either function on the same session as often as you like. Calling `renameSession()` again is safe and the newest title wins. The same holds for `tagSession()`, where the newest tag wins.

The third argument has the type `SessionMutationOptions` and is optional. Its `dir` field is the project directory path and defaults to `undefined`. The code above passes `dir` because the project is known. If you leave it out, both functions search every project directory for the session, and `forkSession()` treats `options.dir` the same way.